A QA engineer tests a Model Context Protocol (MCP) server against several clients. With one client, the server asks for plain model generations but never offers the model any tools, although it does so with the others. She is about to file a bug against the server.

The server may be behaving correctly. In MCP Sampling (server-requested LLM generations through the client, deprecated as of protocol version `2026-07-28`), tool use has its own capability. Clients MUST declare `sampling.tools` to receive tool-enabled sampling requests, and servers MUST NOT send those requests to clients that have not declared it. She should check whether that client sends this declaration:

```json
{
  "_meta": {
    "io.modelcontextprotocol/clientCapabilities": {
      "sampling": {
        "tools": {}
      }
    }
  }
}
```

If the client sends only `"sampling": {}`, it has declared basic sampling, and the server is required to withhold tool-enabled requests.